**Opened my first Safety Case and expected to see the flagged message quoted. It's not there. Is something missing?**

Nothing is missing. A Safety Case in Enterprise Frontier Safeguards (EFS, in beta) never includes prompt or response text. What it holds is identifiers and details such as status, timestamps, policy categories, and any enforcement action taken, along with references to the related Transcripts. A Transcript is the readable copy of a prompt and response that Anthropic writes for your team, so that's where the wording is. Transcripts and Safety Cases go to the same bucket, the one selected under the workspace's **Safety Case and Transcript storage** setting.